A developer at a small software shop has been asked to connect a help system to Zoom's Virtual Agent and wants one list of every call available, without paging through the whole Zoom documentation tree. The Zoom plugin, a partner-built Claude plugin in the GitHub repository anthropics/knowledge-work-plugins, has that list. Its rest-api skill contains the reference file `skills/rest-api/references/virtual-agent.md`, an endpoint inventory for the Zoom Virtual Agent API.

The file describes itself as the authoritative inventory for this product area because it mirrors the official Zoom API Hub OpenAPI document. Its methods and paths are generated from that document's `paths` object, the part of an OpenAPI file that lists each URL path and the HTTP methods it accepts. The developer can open this file to see which operations exist and how each path is spelled.